**Q: Strange one. A batch of new hires is assigned properly in our identity provider, and I can see them in the SCIM directory, but they never show up as members in Claude. What am I missing?**

Check your seats first. When users are assigned correctly in the Identity Provider and appear in the SCIM directory but aren't added to Claude as members, verify that your organization has enough seats purchased and available to add them. The number of available seats is shown in Organization settings > Organization and access. If it's too low for the people waiting, purchase additional seats, then trigger a directory sync.